**Q: I figured each step up in effort buys a similar quality bump on Claude Fable 5.2. Is that how it scales?**

It isn't an even staircase. Claude Fable 5.2 gives you most of its capability gain at `high` effort. Going from `medium` to `high` raised scores on most of the coding and knowledge-work evaluations that Anthropic tracks. Past `high`, at `xhigh` and `max`, the gains are uneven and depend on the task.

Even the `medium` to `high` step has a price, because it uses more tokens and more time. Wherever your evals hold up at `medium`, move down to it. For the levels above `high`, measure on your own tasks rather than assuming an improvement.